A one-line system prompt may be perfectly stable and still too short to cache on the Claude API, because each model and platform sets a minimum token count that the cached portion must reach. Material that tends to pay off is both steady and sent repeatedly: lengthy system instructions, background information, a large context, or tool definitions included in many requests. Reusing such a stored prefix across calls is the job of prompt caching.